**Stopping the Claude Code login request when you have a gateway credential**

To keep Claude Code from asking for a login when your organization's LLM gateway already accepts your credential, make the credential visible before first-run setup begins. The choice depends on the header the gateway reads. For a gateway that reads `x-api-key`, add the `apiKeyHelper` setting to managed settings or to your user file, `~/.claude/settings.json`. Otherwise, define `ANTHROPIC_AUTH_TOKEN` in managed settings, in that user file's `env` block, or in the shell. A PowerShell example:

```powershell
$env:ANTHROPIC_AUTH_TOKEN = "your-gateway-token"
```